**Different wording, same verdict in a RAG evaluation**

An answer written as bullet points, an answer that elaborated beyond its reference, and an answer about `voyage-code-2` that skipped a minor claim about general-purpose corpora all counted as correct in one recorded evaluation. Exact wording was not the test; what mattered was that the key information matched the reference answer and that nothing contradicted it. Those verdicts came from Claude 3.5 Sonnet acting as the LLM judge, a model that grades generated answers, in the Claude Cookbook retrieval augmented generation (RAG) guide dated July 2, 2024.